**Q: I need one job that lists our ported numbers in Zoom Phone and another that changes peering numbers. How do the two classic admin peering scopes split that work?**

A: According to the classic OAuth scopes reference in the Zoom plugin (`anthropics/knowledge-work-plugins`), the listing job maps to `phone_peering:read:admin`. That scope is associated with List ported numbers, Get ported numbers details, List peering phone numbers and List carrier peering phone numbers. The job that makes changes maps to `phone_peering:write:admin`, whose associated APIs are Add peering phone numbers, Update peering phone numbers and Remove peering phone numbers. Although the write scope's description says it views and manages the E164 numbers sent via the peering API, its API list holds only those three.